**My automation layer can grab console logs, but it has no way to press and hold a mouse button or a key. Do I have to spell out every browser tool to say what I support?**

Only the differences need listing. In the `configs` object of the browser use tool, any member (individual tool) you leave out keeps its default. For your executor, the code that runs Claude's calls against the browser, turn `read_console` on and withhold three members:

```json
{
  "type": "browser_toolset_20260801",
  "configs": {
    "read_console": { "enabled": true },
    "left_mouse_down": { "enabled": false },
    "left_mouse_up": { "enabled": false },
    "hold_key": { "enabled": false }
  }
}
```

Everything else is untouched: members such as `left_click` stay enabled, while `file_upload`, `javascript_exec`, and `read_network` stay disabled.